Worktree sessions in the Code tab of Claude Desktop changed their configuration lookup in v2.16120.0 (2026-09-29). On Claude Code 2.1.275 or later, they read project settings, hooks and MCP servers from the project folder that the user opened instead of from the branch checked out in the worktree. Where the session runs outside that folder, the folder's `.claude` config and `.mcp.json` are read-only. The release noted that this now also covered Windows SSH hosts.